**I've been avoiding `denyRead` on Windows because I assumed it gets saved into the profile grant and sticks around forever. Is that how it works?**

No. In Anthropic Sandbox Runtime on Windows (alpha), a session's `filesystem.denyRead` and `credentials.files` denies belong to that session alone. The `srt-win` binary, which the library relies on for this work, writes them on every granted path they cover, working from its own record when it is handed the deny, and releases them when the session ends. They are never recorded with the profile read grant, the lasting permission that lets sandboxed commands read parts of your user profile. A read-denied file that sits inside an `allowWrite` root is also fine.